**What do I actually type once Asana is hooked up to Claude Code?**

Ordinary sentences. After you connect your Asana account, the Asana plugin lets you work with your workspace in natural language. Its marketplace listing suggests four prompts to try. For your own workload there is "Find all my incomplete tasks due this week", and for adding work, "Create a new task in the Marketing project assigned to me". Two more look at a named project: "List all sections in the Product Launch project" and "Show me the status of the Q2 Planning project".